An interior designer likes a photo of a lamp that Claude displayed in a chat and wants to know where it came from. The photo is an image result from web search in Claude, and each such image includes a source link. Following that link takes her to the original page for more details.

Image search in Claude is powered by Bing. Claude selects images from those web search results and displays them alongside its text response. The Microsoft Privacy Statement, at https://www.microsoft.com/en-us/privacy/privacystatement, applies to it. Image results appear when web search is enabled on a supported model such as Fable 5.1, with no separate setting. She enables it by clicking the "+" button in the lower left corner of the chat window and selecting "Web search," unless she has the new Claude experience, which has no toggle.